**Blocking content from Claude by Microsoft Purview label**

Keeping content that carries certain Microsoft Purview sensitivity labels away from Claude is configured differently for each Microsoft 365 connector in Claude Desktop on third-party inference. On the remote connector hosted by Anthropic, blocking follows whichever labels a Claude Enterprise organization has blocked for the tenant, and the local connector's label list doesn't apply there. On the local connector, which runs on users' devices, an administrator names the labels to block in the connector's own configuration, using `sensitivityLabels`.